During an experiment, a developer on a community radio station's playlist agent pointed two optional settings, `store.control_database_url` and `store.listen_database_url`, at a spare database. The main setting, `store.database_url`, still leads to the original one. Now the station plans to upgrade self-hosted Claude Managed Agents from release 0.17.0.

When an upgrade starts from 0.17.0 or earlier, strings that reach different databases make the migration or the server fail. If `store.control_database_url` or `store.listen_database_url` is set, it has to point at the same database as `store.database_url`.

The developer compares all three strings and corrects the two that lead elsewhere, editing the new release's files while the old release is still running. A deployment that sets neither optional value has nothing to change for this rule, and one that sets just one of them checks only that one.